**We're reorganizing in Zoom Revenue Accelerator. I figured I'd change a team's parent with `PATCH /zra/team/{teamId}`. Is that the call? I also need to find users who aren't on a team.**

That is the wrong path for the move. `PATCH /zra/team/{teamId}` (`UpdateTeam`) updates the team name. Moving a team to a new parent has its own operation, `MoveTeam`, on the `parent_team` subpath. For your second need, `ListUnassignedTeamUsers` lists unassigned team users. The Zoom plugin's Revenue Accelerator API reference in anthropics/knowledge-work-plugins gives the two calls as:

```
PATCH /zra/team/{teamId}/parent_team
GET   /zra/team/unassigned_team_users
```

The move takes the team's ID in its path, while the unassigned-users call takes no `{teamId}`.